`.claude/agents/test-agent.md` in the claude-agent-sdk-python repository is an agent definition written in Markdown. It opens with front matter, a block of fields between two `---` lines, which holds `name`, `description` and `tools`. Here `name` is `test-agent` and `tools` is `Read`. A Markdown body follows with the agent's instructions, telling it to give a brief, helpful answer when asked a question.

```markdown
---
name: test-agent
description: A simple test agent for SDK testing
tools: Read
---

# Test Agent

You are a simple test agent. When asked a question, provide a brief, helpful answer.
```